**Matching a federation rule to the job Terraform does**

Provisioning Claude Managed Agents and administering an organization call for different federation rules on the Claude API. Organization resources in the Anthropic Terraform provider need a rule carrying `org:admin`. Managed Agents resources accept exactly one scope from a federation profile: `workspace:developer`. To tell whether these requirements apply, look at where the token came from. The federation environment variables yield the equivalent of a federation profile, whereas `auth_token` in the block and `ANTHROPIC_AUTH_TOKEN` pass along a token that still counts as its original credential.